**Resending a declined request to an unlisted model**

An application whose Claude Opus 5 request was refused can resend it to whichever model it likes, as long as the retry includes no credit token. The choice narrows once the application wants to redeem fallback credit or to name the model in a `fallbacks` list. Both of those accept only models approved for the requested one, which for Claude Opus 5 means `claude-opus-4-8`. Claude Platform calls such a model a permitted fallback model.